Two co-founders of a restaurant inventory tool disagree before a board meeting. One worries that competitors will build the same thing, and the other worries that customers will walk away. Anthropic's "The Founder's Playbook: Building an AI-Native Startup" treats these as separate problems with separate defenses at the Scale stage. Compounding data network effects make a product harder to replicate: the behavioral signals that users generate, such as which outputs they accept and which they reject, are described as time-locked, context-specific and impossible for a copycat to recreate. User workflow lock-in makes a product harder to leave, because customers have built automations, training and data connections around it. Following that distinction, the first co-founder's concern calls for a feedback loop built on interaction data, and the second's calls for deeper embedding in customers' daily operations.